**`content_block_stop` and parse errors in the TypeScript Claude SDK**

`content_block_stop` is the stream event at which the TypeScript Claude SDK materializes a tool's input. If a tool sets `eager_input_streaming` (input streamed without API validation) and the JSON cannot be parsed, the error rejects whatever is being awaited at that moment. That is the `for await` loop when iterating events, otherwise `finalMessage()`. Wrap both together:

```typescript
try {
  for await (const event of stream) {
    // handle events
  }
  const message = await stream.finalMessage();
} catch (err) {
  // handle only the JSON parse error; rethrow everything else
}
```